**Q: We're nervous about putting an untried voice agent in front of real callers. Is there a way to rehearse it first with the ThunderPhone connector in Claude?**

There is. The ThunderPhone connector supports testing a phone agent before it goes live, in three parts. Claude can generate test scenarios, run simulated calls against a draft of the agent, and read back the results for each scenario. Because the results come per scenario, you can see how the draft handled each case individually before deciding to deploy. Two of the connector's tools deal with scenarios: `generate_test_scenarios` and `create_test_scenario`. ThunderPhone is the voice AI platform for phone agents that answer and place real calls, and the connector gives Claude access to your workspace on it.